An empty result with no error from the beta Usage and Cost Analytics API on Claude Platform calls for two checks. Compare the model name letter by letter, since a typo silently matches nothing. Then confirm that the dimension fits the organization type: only Claude Console organizations have `api_key_id`, only Claude Enterprise organizations have `slack_channel_id`, and an inapplicable dimension stays `null` on all rows. Project tags, chat and session tags, `claude_project_id`, `organization_id`, and `rbac_group_id` are the exceptions that respond with an error.